An engineer at a game studio wants to run the company's build-triage agents on a server that the studio operates. A teammate mentioned that the studio may already be approved for this, but the engineer is signed in to a personal organization and is unsure where to start.

The product that fits is self-hosted Claude Managed Agents, and it requires access to be granted. There are two routes:

* If no organization at the studio has access yet, request it by contacting your Anthropic account team.
* If you belong to a Claude Console organization that already has access, sign in to the Claude Console at https://platform.claude.com and switch to that organization.

Here the engineer should first check the organizations available in the Claude Console and switch to the studio's approved one. If none has access, the next step is the account team.